**One conversation history, two independent continuations**

Some agent apps need two separate continuations from a single conversation, each resumable on its own, while the starting conversation remains exactly as it was. The Claude Agent SDK produces this by copying the existing session's history into a brand-new session that has a different session ID and grows in its own direction from the copy point. The existing session's ID and stored history are left alone. This operation is called forking a session.